An abstractor who answers registry questions from patient charts says she will not accept a machine's answer unless she can see where it came from. Carta Healthcare's Lighthouse platform, as Anthropic's case study describes it, supplies that. Claude serves as Lighthouse's AI engine for clinical registry abstraction. It interprets both structured and unstructured medical data semantically, using the clinical context to formulate answers, provide justifications and surface direct citations from the medical record. The case study also says the system can find evidence that is easy to miss in a manual review, such as documentation buried deep in a chart or originating from encounters years earlier.